To send more than one user ID as a filter to the Claude Enterprise Spend Limits API, write the parameter once per ID. Two members, `user_01AbCdEfGh` and `user_01JkLmNoPq`, need two copies of the name, each ending in `[]`:

```text
user_ids[]=user_01AbCdEfGh&user_ids[]=user_01JkLmNoPq
```

Repeating a name with `[]` for every value is called bracket notation, and list parameters in this API use it.